If Mac users in a Claude for Government organization find no folder they can select as a project folder in Claude Desktop, one cause is a list written entirely with Windows paths. There are two fixes: add an entry in Mac form, or add one beginning with `~`, which resolves to the member's own home folder on Windows and Mac alike. The entry goes in **Allowed workspace folders** on the admin portal's **Config** page.